**Can an Inference hooks server read the system prompt or a file's bytes?**

A policy that needs the system prompt, the tool definitions, or Claude's hidden reasoning won't find them in what Anthropic sends for a verdict under Inference hooks (Claude Enterprise only). File bytes can come solely in a file frame. For an attachment handed to Claude as nothing more than a path, the server sees only whatever text tools read back from it. What does arrive is earlier turns, message text, extracted attachment text, and tool calls and results up to the current model call, which together form the transcript.